During code review, Sofia notices that a junior colleague starts every call in their tunnel helper file with the same variable, `tunnelID`. He reasoned that the tunnel appears first in each URL, so it must also come first in each method call.

For two beta methods of the Anthropic TypeScript SDK, that reasoning fails. `client.beta.tunnels.certificates.retrieve(certificateID, { ...params })` and `client.beta.tunnels.certificates.archive(certificateID, { ...params })` act on one tunnel certificate, and their first argument is the certificate ID, not the tunnel ID. `retrieve` sends GET /v1/tunnels/{tunnel_id}/certificates/{certificate_id}, while `archive` sends POST /v1/tunnels/{tunnel_id}/certificates/{certificate_id}/archive. Both return a `BetaTunnelCertificate`. The colleague's habit does fit `create` and `list` in the same group, which lead with the tunnel ID.

```ts
// client: the SDK client; params: each call's request parameters
const cert = await client.beta.tunnels.certificates.retrieve(certificateID, { ...params });
const archived = await client.beta.tunnels.certificates.archive(certificateID, { ...params });
```